To learn how large a GEO study's download would be, which organism it covers and which nf-core pipeline suits it, a user can request the metadata ahead of downloading. The same report gives the title and summary, an auto-suggested genome, sample and run counts, and data types such as RNA-Seq or ATAC-seq. In the nextflow-development skill of Anthropic's bio-research plugin, the `info` subcommand of `sra_geo_fetch.py` produces it, shown here for study GSE110004:

```bash
python scripts/sra_geo_fetch.py info GSE110004
```